**Which model balanced intelligence and speed in July 2024**

For high-throughput work such as targeted marketing and sales forecasting, the goal was a model that struck the best balance between speed and intelligence. As of July 2, 2024, the evaluation set in the Claude Cookbook's retrieval augmented generation (RAG) guide gave that role to Claude 3 Sonnet. The judgment concerned an older generation of Claude models and is tied to that date.